A pathologist in a research group does not trust a cell count until he has seen the tissue behind it. When a colleague shows him a figure from an AI analysis, his first request is to look at the slide. The Owkin connector in Claude allows exactly that: Claude retrieves whole-slide images directly within the chat interface, so researchers can build confidence in the output of Owkin's Pathology Explorer, the agent that analyzes H&E slides from TCGA. One prompt can both pick out a slide and display it:

```
Find the slide the most enriched in eosinophils from cohort TCGA_BRCA and plot it.
```

He can then judge the image against the reported result without leaving the conversation. The integration is for Research Use Only and needs an Owkin platform account.